A developer at a staffing agency wrote a handler so that his Zoom chatbot would respond to messages, yet the handler never runs. He typed the event's name from memory and recently moved one module to a new address.

Both details are covered by the event and state handling step of the Rivet SDK runbook in the partner-built Zoom plugin (Anthropic's `anthropics/knowledge-work-plugins` repository), which applies to `@zoom/rivet` apps.

Event names must be matched exactly. The runbook's examples are `bot_notification` and `interactive_message_fields_editable`, so he should compare the strings in his listeners character by character.

The runbook also says to keep module-specific webhook endpoints aligned with Marketplace subscription settings. After moving the module, he should check that the endpoint configured in the Marketplace subscription is the one where that module now serves `/zoom/events`.